Halfway through drafting a reorder plan with Claude, Tomasz, who manages purchasing for a bicycle shop, realizes the discussion is running on guesses. The actual supplier list and stock counts are in the shop's Airtable tables. He has seen that an add-on for Airtable exists and asks a colleague when it is really meant to be used.

The Airtable connector's listing in the Claude marketplace answers directly. It says Airtable for Claude "is ideal anytime you need quick access to structured internal data to inform your conversation." That is the listing's own claim, and it has three parts: the access is quick, the data is structured and internal, and the aim is to inform a conversation. Tomasz's situation fits each part, since his stock counts are organized company records and he needs them now, in the middle of a chat.